S&P - Deterministic Retrieval, a plugin in the Claude marketplace that offers structured, API-driven access to S&P Global data, is built by Kensho. The plugin's listing describes Kensho as "S&P Global's AI innovation engine". The data that the plugin returns is S&P Global's, and Kensho is the builder that the listing credits for the solution.